**`foreach (BetaContentBlock block in resp.Content)`: the reading loop (C#, beta)**

`foreach (BetaContentBlock block in resp.Content)` walks the blocks of a `BetaMessage`, the reply type for beta Claude API calls in the Anthropic C# SDK. The list is an `IReadOnlyList<BetaContentBlock>`, and each element is a discriminated union, meaning a single type that stands for one of 18 variants. Inside the loop, an `if` around a `TryPick*` method narrows the element to a specific variant.

```csharp
foreach (BetaContentBlock block in resp.Content)
{
    if (block.TryPickToolUse(out BetaToolUseBlock? tu))
    {
        string s = tu.Input["name"].GetString()!;
    }
}
```